Skills and Model Context Protocol (MCP) load differently and therefore behave differently in their use of tokens. A skill, which holds procedural knowledge for Claude, loads on demand when it is relevant, and this preserves context. MCP, which provides tool connectivity, is always available once connected, and its definitions are loaded upfront. Anthropic sets out this contrast in "Extending Claude's capabilities with skills and MCP servers," published December 19, 2025.